A florist's delivery-planning agent sent a van across town twice, and the developer who found the faulty step pasted a screenshot of it into the pull request. The reviewer wants to see what happened just before and after, which a cropped image cannot show.

A link does this better. The Claude Console session viewer for Claude Managed Agents (beta) can open a session at a specific event. Copy the session's URL and append this query string, with the event's ID in place of the placeholder:

```text
?event={event_id}
```

The reviewer lands on that event with the rest of the session available around it. Once inside, the timeline minimap, a zoomable overview of the session's activity over time, offers another way to move: selecting a mark jumps to that mark's event. The reviewer must be a Developer or Admin, since only those roles can access the viewer.